**Q: We've got a small team using Claude for all sorts of things, and I'm trying to figure out which jobs are worth packaging as a Skill. What kinds of work suit them?**

Anthropic's advice, in its March 2026 guide "Skills explained," is to choose Skills when Claude needs to perform specialized tasks consistently and efficiently. Skills are folders of instructions, scripts and resources that Claude loads when relevant. The guide names three groups of work that fit:

- **Organizational workflows:** brand guidelines, compliance procedures and document templates.
- **Domain expertise:** Excel formulas, PDF manipulation and data analysis.
- **Personal preferences:** note-taking systems, coding patterns and research methods.

The first group captures how an organization does things, the second captures know-how in a field, and the third captures an individual's own way of working.